**Q: Voice mode on desktop and web, dictation on phones only. Have I got Claude's platforms right?**

Mostly, with one addition: voice mode runs on phones too. Anthropic's Claude changelog entry from December 17, 2026, which covered voice and dictation languages, says that voice mode, where you talk with Claude, works on Claude for iOS and Android, Claude Desktop, and the web. Dictation, where you speak your prompts, is listed for Claude for iOS and Android. So the iOS and Android apps offer both features, while the entry names Claude Desktop and the web for voice mode alone. Someone who wants to dictate a prompt would use one of the two mobile apps.